Lists of tickets and lists of projects both need the same wrapper, with the rows plus counts and a flag for more results, and a backend engineer doesn't want to write it twice. The Canopy build plan, in Anthropic's archived `riv2025-long-horizon-coding-agent-demo` repository, handles this with `PaginatedResponseSchema`. It is a generic function rather than a fixed schema: it takes any Zod item schema and returns a schema for a page of those items.

```typescript
export const PaginatedResponseSchema = <T extends z.ZodTypeAny>(itemSchema: T) =>
  z.object({
    items: z.array(itemSchema),
    total: z.number(),
    page: z.number(),
    limit: z.number(),
    hasMore: z.boolean(),
  });
```

The resulting object has `items`, an array validated by whatever schema was passed in, along with numeric `total`, `page` and `limit` and a boolean `hasMore`. The function sits in `shared/src/schemas/common.ts` of Canopy, a JIRA-like project management app.